**Pagination and rate limits in the Asana REST API**

The asana-api skill's reference, in Anthropic's claude-tag-plugins repository, says that Asana collection GETs page with `limit` (1-100) plus an opaque `offset` taken from `next_page`. Search does not paginate. The reference gives rate limits per workspace + token: 150/min on free, 1500/min on paid and 60/min for search, with a cost-based limiter in addition. A `429` response carries a `Retry-After` header.